Someone who wants to see every place they are signed in to Claude for Government, or to end a sign-in on another computer without going to it, needs a single list of their active sign-ins. Each sign-in through a web browser or a Claude application creates a session. The web portal collects these on its **Sessions** tab, which is open to every Claude for Government account holder.